Noor, a data engineer, has a migration too large for one sitting. She wants the agent to keep picking the work up again, session after session, while she is away from her desk for the weekend.

For unattended multi-session runs, the Claude Code config README in Anthropic's repository anthropics/cwc-long-running-agents recommends pairing the config with something that drives the loop. It names two options. One is the `ralph-loop` plugin, found under `plugins/ralph-loop` in the anthropics/claude-plugins-official repository. The other is a wrapper script that calls this command in a loop:

```bash
claude -p "continue from PROGRESS.md"
```

The `-p` flag runs Claude Code headless, and the prompt directs each run to continue from the progress file. Noor chooses one of the two options and uses it alongside the `.claude/` folder that she copied into her project.